Cumulative free cash flow for 2025-2029 is the only multi-year figure among the eight results compared across the Bull, Base and Bear cases. The other seven are all 2029 estimates: revenue, EBITDA, net income and free cash flow in millions of dollars ($M), EBITDA margin and free cash flow margin as percentages, and earnings per share. These rows form the scenario output table template on the Scenarios tab of the initiating-coverage skill, which Anthropic includes in the equity-research plugin of its anthropics/financial-services repository on GitHub.